A nightly script at a small museum needs to ask Claude one thing, such as a short caption for a new exhibit, and use the answer. Owen, the volunteer who maintains the script, finds it excessive to open a conversation and loop over streamed messages for a single question with no follow-up.

The Claude Agent SDK V2 API, whose TypeScript functions carry the `unstable_v2_` prefix, includes a one-shot call for this case. `unstable_v2_prompt()` takes the question and an options object, and it returns the result directly:

```typescript
const result = await unstable_v2_prompt('Question?', { model: 'sonnet' });
```

Owen's code contains no session variable, no `send()` and no `stream()` loop. He replaces `'Question?'` with his caption request and works with `result`. A runnable demonstration is the `one-shot` mode of the hello-world-v2 example in anthropics/claude-agent-sdk-demos: `npx tsx v2-examples.ts one-shot`.